**Questions from an administrator new to the Claude Admin API**

*Our audit output shows IDs beginning with `svac_`, `fdis_` and `fdrl_`. What are they?*
They are Workload Identity Federation resources. `svac_...` marks a service account, the non-human identity behind service account keys and federation tokens. `fdis_...` marks a federation issuer, meaning an OIDC identity provider whose tokens may assert workload identity for your organization. `fdrl_...` marks a federation rule, which maps tokens from an issuer to service accounts and scopes. Managing any of them requires an `org:admin` access token.

*We are a Claude Enterprise organization. Which key do we use?*
Create an Enterprise Admin API key in claude.ai. Within the core Admin API, it applies to members, invites and organization info. The beta Usage and Cost Analytics API is open to you too, using a key scoped with `read:analytics`.

*We also have a Claude Console organization. Can it call the Spend Limits API?*
No. That API is Enterprise-only, like groups, custom-role reads, Claude Academy enrollments and the Plugins API. The beta Claude Tag API, project tag endpoints and Claude Code Managed Settings API are restricted to Enterprise as well. Both organization types can call the beta IP allowlist endpoints.

*What are organization webhooks for?*
They let you register webhook endpoints that receive events concerning enforcement actions on the user profiles of your organization.

*If a call to remove someone fails, is the access gone anyway?*
It stays in place. Confirm success on each request that revokes access.